Risotto is a plugin listed in the Claude marketplace, at claude.com/marketplace/plugins/risotto. Its one-line summary reads "Run Risotto tools and search tickets and knowledge", which describes its two main jobs: executing the tools available in Risotto, and looking through tickets and the knowledge base. The listing page carries an "Add to Claude" button for connecting it.